The `read:analytics` scope is what an API key must carry to call the Claude Enterprise Analytics API, which includes the cost endpoint used to report Claude Tag spend per Slack user. Two conditions limit access. The organization has to be on a Claude Enterprise plan, and the key can be created only by the organization's primary owner. The primary owner creates it at `claude.ai/admin-settings/api-access`.